An Inference hooks integration is built around an AI security server: the HTTPS endpoint that receives content from a Claude Enterprise organization and answers with an allow or deny verdict before Claude processes it. Building that server involves three areas of work. The developer implements the request and verdict schemas, verifies the signatures on incoming requests, and handles the operational semantics of Inference hooks. The endpoint must be an `https://` URL on port 443, on a publicly routable host, reachable without redirects. Reverse-tunnel hosts such as ngrok are not supported.